**Credentials and tokens in a Zoom Video SDK Android app**

The Zoom plugin is a partner-built Claude plugin for planning, building and debugging Zoom integrations, kept in Anthropic's knowledge-work-plugins repository on GitHub. Its video-sdk skill includes an Android reference on environment variables, the named configuration values that an app and its backend rely on. Three of the values it describes concern authentication.

The first is `ZOOM_VIDEO_SDK_KEY`. The reference marks it as required and describes its use as "Video SDK credential pair", meaning that it belongs to the pair of credentials for a Video SDK app. A developer finds it in Zoom Marketplace by opening the Video SDK app and going to App Credentials.

The second is `ZOOM_VIDEO_SDK_SECRET`, located on that same path: Zoom Marketplace -> Video SDK app -> App Credentials. It is also required, but its entry carries a condition that the key's entry does not, reading "Yes (server only)". Its purpose is token/JWT signing, where a JWT is a JSON Web Token. Because the secret is server-only, it is configured on the backend and not in the Android app.

The third value, `VIDEO_SDK_TOKEN`, is handled differently. The reference places it under the heading "Runtime-only values" and says that it "should be short-lived and generated server-side." The key and the secret are looked up in Zoom Marketplace, whereas the token is produced on the server at runtime and is meant to expire soon. Both instructions point to the server: the secret used for signing stays there, and the token is generated there.